Fifty Messages API requests submitted together to Claude, run asynchronously, yield fifty results: that one-to-one behavior belongs to batch processing. To read the results with the Anthropic Python SDK, wait until the batch has ended, then loop over the results call with the batch's ID. The method for this is `client.messages.batches.results(batch_id)`.

```python
client = anthropic.Anthropic()
for entry in client.messages.batches.results(batch_id):
    result = entry.result
```